`egress.cmaServer` and `egress.clusterCIDRs` do opposite jobs in a `cma-values.yaml` that sets `egress.mode: publicInternet` for self-hosted Claude Managed Agents on Kubernetes. The first opens the sandboxes' path to your servers. The second lists addresses to block.

```yaml
egress:
  mode: publicInternet
  clusterCIDRs:
    - 203.0.113.10/32   # the cluster's API endpoint
  cmaServer:
    pods:
      namespace: cma-server
      matchLabels:
        anthropic.com/role: server
    port: 8400
```

The sandboxes chart already blocks `10.0.0.0/8`, `172.16.0.0/12`, `192.168.0.0/16` and `100.64.0.0/10`. List any pod, service or node range that falls outside them. In this mode, sandbox code can send readable data to the public internet.